A developer on a video-game studio's tools team has permission to create anything in the studio's cloud account. He has been asked to point Claude's safety data at a studio-owned Amazon S3 bucket, but he doesn't know where the setup file comes from or how to tell whether his configuration works.

Both answers are in the Claude Console. The feature is customer-owned storage in Enterprise Frontier Safeguards (EFS, in beta), which keeps a workspace's Sealed Safety Data in the customer's own bucket. Its **Connect storage** dialog supplies the setup file and also tests the setup.

Cloud permissions cover only part of the job. The setup needs an Organization Admin in the Claude Console, who gets the setup file and connects the bucket. If the developer doesn't hold that role, he should bring in a colleague who does before he begins.